**Branching code on whether a handoff is possible**

Error-handling code often needs a single branch point: can a different model pick up this refused turn or not? For Claude API requests with the Resumable Messages beta turned on, the refused response answers that question itself. A handoff is possible when the response supplies a token, which it signals with the value `available_on_other_model`. The value `unavailable` says that no model can take over. Both are read from `stop_details.resumption.type`. Whichever branch executes, the code skips every tool call contained in the refused output.